**Cloudinary connector in Claude: what can it list? Anything for usage?**

Four listing tools appear on the Cloudinary connector's page in the Claude marketplace: `list-images`, `list-videos`, `list-files` and `list-tags`. Images, videos and files each get their own tool, and tags have one as well. For usage, the connector includes `get-usage-details`. That tool is separate from the similarly named `get-asset-details`, which the listing also includes. All five are among the 22 tools that Cloudinary's connector lists for Claude.